**`sessions_started_total` on a one-shot environment**

`sessions_started_total` is the Claude Code self-hosted runner's Prometheus counter for spawned session child processes. It increments at spawn and stays visible for as long as the session lives, so scrapes reliably pick it up even on a one-shot environment (`--capacity 1` with `--drain-grace-sec 0`, the default). Its meaning shifts there, however. Because each runner process exits moments after its one session ends, the series reads closer to "sessions currently running" than to a cumulative count. Self-hosted environments are a public beta on Team and Enterprise plans.